**Reading the error "is bound to a different conversation"**

A 400 error saying that a block `is bound to a different conversation` means a thinking block failed the prefix check, which the Claude API reference calls the conversation check. One cause is that the system prompt, tools, or messages ahead of the block differ from those present when Claude wrote it. The API can tell because models with preserved thinking, Claude Fable 5.2 and Claude Sonnet 5.6 among them, store a fingerprint of that preceding content in each block's `signature`.